**Arguments of `spend_limits.set`**

Three arguments go to `client.beta.organization.spend_limits.set` when the Python SDK raises a Claude Enterprise member's cap. `scope` identifies the member, `amount` is a string in minor units such as cents, and `period` is a single string, not a list. The call returns a spend limit object that carries `id` and `amount`.

```python
client = anthropic.Anthropic()

spend_limit = client.beta.organization.spend_limits.set(
    scope={"type": "user", "user_id": "user_01AbCdEfGh"},
    amount="500000",
    period="monthly",
)

print(f"id: {spend_limit.id}")
print(f"amount: {spend_limit.amount}")
```